A manufacturing firm runs a quality-inspection agent on its own servers and wants it to remember defect patterns between shifts. Today the developer pastes yesterday's notes into each new prompt, and wonders whether a built-in option exists and whether switching models would get a generally available version.

Memory stores in self-hosted sandboxes fit. A memory store holds memories that the agent reads and writes as files, and a worker on your infrastructure downloads and syncs them. The feature comes through Claude Managed Agents on the Claude API and is in beta on every model, so the choice between, say, `claude-opus-5-5` and `claude-sonnet-5-5` doesn't change its status. It requires the beta header `managed-agents-2026-04-01`. List the stores in `resources` when you create the session, up to 8 per session. The worker must be `ant` CLI 1.33.0 or later, or `EnvironmentWorker` from the Python, TypeScript, or Go SDK.